Pull requests are how the maintainers of an open-source map-tile server change their release checklist. The checklist and its helper scripts sit in GitHub. One maintainer is building a release assistant on Managed Agents and currently pastes the checklist into the agent's instructions by hand after each merge.

That checklist can become an Agent Skill: a reusable, filesystem-based resource whose required file is `SKILL.md`, with `name` and `description` in YAML frontmatter.

```markdown
---
name: release-checklist
description: Walks through the tile server release steps. Use when preparing a release.
---
```

Managed Agents accepts skills by two routes. They can be attached in the agent's `skills` array, or they can be loaded from a GitHub repository mounted on the session. Because these files already live in GitHub, the maintainer mounts that repository on the session and loads the skill from there. He reviews every bundled file first, since a malicious Skill can misuse tools.